Claude Sonnet 5.6 costs $2 / $10 per million input/output tokens, while Claude Haiku 5.5 starts from $0.10 / $0.50. Both use adaptive thinking, where the model decides how much to think, and on Claude Sonnet 5.6 it is always on. The knowledge cutoff is Oct 2026 for Claude Sonnet 5.6 and Jun 2026 for Claude Haiku 5.5. Each defaults to `medium` effort on the Claude API and has a 1M-token context window and 128K max output.